An architecture diagram for a music-lesson booking app has a box labeled "token signer," and the new hire has placed it on Anthropic's side of the line. She expects Anthropic to hand the back end the signed JWT it uses to prove which app is calling.

The box belongs on the app's side. In Claude Platform OAuth (a beta service), that component is the identity provider: the service in your own infrastructure that signs short-lived JWTs for your back end and publishes its public keys as a JSON Web Key Set (JWKS). It is never Anthropic.

The identity provider, not the app itself, issues and signs the client assertion, which is the JWT that authenticates the OAuth app. The assertion's `iss` claim is the identity provider's issuer, and `auth.claude.com` checks the JWT against the keys registered for that issuer and the app's settings.